**`take_finished(MAX_IDLE_SECONDS)` after Claude ends its turn**

`take_finished(MAX_IDLE_SECONDS)` is the call that Anthropic's Python example of async tools on the Claude Messages API makes when a response has no tool calls. With `MAX_IDLE_SECONDS = 1800`, it waits up to 30 minutes for a background call to finish.

```python
if not calls:
    add_response(response.content)
    late_results = take_finished(MAX_IDLE_SECONDS)
    if not late_results:
        return
    add_results(late_results)
    continue
```

Finished calls yield late results, which the loop sends before continuing. The loop ends if none finishes in time, and it also ends when Claude's turn ends with no call running.